With **Your own server certificate** selected for a Claude Enterprise MCP tunnel install, the check for automatic renewal is skipped. The expiry dates of the server certificate and of its certificate authority (CA) are set by you. Before those dates, you renew the server certificate and replace the CA yourself. Every install made with `kubectl apply` uses this option, so these duties always apply to it.